Take a workload of 4 million input tokens and 1 million output tokens. At $10 per million for input and $50 per million for output, the base cost is $40 plus $50, or $90. Sent as Batch API requests, which are 50% off on input and on output, the same tokens cost $45. These are the rates of Claude Mythos 5, which only verified organizations can use.